**Going from Claude Opus 4.5 to Claude Opus 5.6. Does the code that consumes tool call input need review?**

It does. Check how your code reads tool input as part of the move. On the Claude Opus 5.6 migration checklist for Messages API code, this item appears for two starting models only, Claude Opus 4.5 and Claude Opus 4.1. Teams that start from Claude Opus 4.6 or a later Opus model, or from Claude Sonnet 5, Sonnet 5.5 or Sonnet 5.6, don't have it on their list. Since you are on Claude Opus 4.5, exercise your tool handlers against `claude-opus-5-6` in a development environment before production traffic changes over.